Whenever the check on his plugin collection fails, Henrik's pipeline pages the plugin authors, and they often find nothing wrong. He wants it to distinguish a passing glitch from a real mistake.

The report from Validate Plugin Marketplace Archive, in the Plugins API for Claude Enterprise organizations, supports this through `manifest_error_code`, the stable identifier set when nothing could be validated. For these codes, the pipeline should send the same request again later:

```
marketplace_host_rate_limited
marketplace_host_server_error
marketplace_host_timeout
marketplace_host_unreachable
marketplace_repo_access_denied
marketplace_validate_deadline_exceeded
marketplace_validate_network_error
```

Any other code usually points to something that needs fixing, and `manifest_error` describes it, so those are the cases to send to the authors. More codes may be added, so the pipeline has to handle values it has not seen. `marketplace_validate_deadline_exceeded` can recur when outside plugin sources are too many or too large.